`always_allow` and `always_ask` can each appear as the `type` of the `evaluation` object on a Claude Managed Agents tool-use event, naming the resolved permission policy. With `{"type": "always_allow"}`, the top-level `evaluated_permission` is `"allow"` and the call ran; on a custom tool event, `"allow"` instead means the call is yours to run. With `{"type": "always_ask"}`, the top-level value is `"ask"` and the call is paused for your approval. The paused case has these fields:

```json
{ "evaluated_permission": "ask", "evaluation": { "type": "always_ask" } }
```